**`peek(accumulator::accumulate)` in a Claude stream pipeline**

The step `peek(accumulator::accumulate)` passes every streaming event to a `MessageAccumulator` while the rest of the pipeline keeps processing those events. In the Anthropic Java SDK, the accumulator is made beforehand with `MessageAccumulator.create()`. Once the stream has finished, `accumulator.message()` returns the complete `Message`. That last call throws unless the stream was read to its end.

```java
MessageAccumulator accumulator = MessageAccumulator.create();
try (StreamResponse<RawMessageStreamEvent> streamResponse = client.messages().createStreaming(params)) {
    streamResponse.stream()
        .peek(accumulator::accumulate)
        .flatMap(event -> event.contentBlockDelta().stream())
        .flatMap(deltaEvent -> deltaEvent.delta().text().stream())
        .forEach(textDelta -> System.out.print(textDelta.text()));
}
Message message = accumulator.message();
```